**The install said it succeeded, but I like proof. How can I see that my Claude Code plugin is really active and that its skill got picked up?**

Two shell commands cover it. The first lists your installed plugins:

```bash
claude plugin list
```

Look for the plugin's install id, for instance `my-first-plugin@my-marketplace`, shown with `Status: ✔ enabled`.

The second shows what that plugin loaded:

```bash
claude plugin details my-first-plugin
```

Find the part of the output headed `Component inventory`. For a plugin with a single skill named `hello`, it reads `Skills (1)  hello`. As a final test, start a session and run the skill by entering `/my-first-plugin:hello`.